An Owner's switch is the condition for Business Associate Agreement (BAA) coverage of six features in a Claude Enterprise organization: cloud scheduled tasks, Remote Control, Claude Code cloud sessions, unified Claude, Cowork (local mode), and local sessions in the Code tab of Claude Desktop. Applying the unified HIPAA configuration isn't enough by itself. The setting for the Code tab is Desktop, and the one for unified Claude is Chat and Cowork unified. Order matters for cloud scheduled tasks, which must be enabled after unified Claude.